Restricted compliance configurations, zero data retention among them, cause the Claude Tag API to refuse three kinds of request from a Terraform apply: setting up a channel, attaching a Bundle, and changing a setting. Removal is treated differently. The API still removes a channel, even with Claude on, so don't try to change `enabled` ahead of the removal. These limits concern the Claude Tag resources in the Anthropic Terraform provider, which call a beta API offered to Claude Enterprise organizations only.